**I was about to open a support ticket to get the Entity ID and ACS URL for our Claude and OneLogin integration. That's how you get them, right?**

No ticket is needed, and contacting Support isn't how these values are provided. The Audience (Entity ID), the ACS URL, and the SCIM credentials for OneLogin single sign-on (SSO) with Claude all appear in the WorkOS setup flow, which you reach from your Claude organization's settings. Start the SSO setup flow there first, then leave it open next to the OneLogin Admin portal while you configure the application, because you will copy values out of it and upload metadata into it. The SCIM credentials are relevant only on Enterprise plans and eligible Console organizations, where SCIM user provisioning is available.